A tool call that an AI security server denied can still run, and in one state of Claude Enterprise Inference hooks that is the intended result. If the server's records show tool call frames arriving and deny verdicts going back while the calls proceed, look at **Mode** on the Inference hooks settings page. With **Mode** on **Shadow mode** and **Enforce verdicts** on, tool calls are never blocked. The frames still reach the server because **Validate tool calls** is on.